**Q: I'm new to the claude-for-legal privacy plugin. What actually happens, step by step, after I ask it for a privacy impact assessment?**

The `pia-generation` skill in the privacy-legal plugin (anthropics/claude-for-legal) begins by loading your house style for a Privacy Impact Assessment (PIA) from `~/.claude/plugins/config/claude-for-legal/privacy-legal/CLAUDE.md`. That covers the trigger, structure, depth and sign-off your team uses. Next it checks whether a PIA is actually needed. It then runs an intake, asking the product-team questions. After that it writes the PIA in house format and includes a privacy policy consistency check. Finally, it outputs the assessment with a conditions list and named owners and routes it for sign-off.